**Claude replied "I've updated the customer's record" through the API, but our CRM shows no change. What did I miss?**

You need a tool for that action. Claude can describe updating a record, sending an email or writing a file, but only a tool can perform it, because the model never runs anything on its own. Actions with side effects are a core case for tool use. Define a tool for the CRM update with a schema for its inputs. When Claude calls it, the Claude API response contains a `tool_use` block with the tool name and JSON arguments. Your application performs the update with those arguments and reports the outcome in a `tool_result` block on the next request, and the conversation continues from there.